**Does the gateway URL always need a `{model}` placeholder? Ours only exposes `/v1/messages`.**

Not always. On a self-hosted Claude Managed Agents server with `format: anthropic-messages`, `inference.gateway.url` is the complete URL of the gateway's Messages route, and it contains no `{model}`:

```yaml
inference:
  provider: gateway
  gateway:
    url: "https://llm-gateway.example.com/v1/messages"
    format: anthropic-messages
    model_map:
      claude-opus-5-6: "corp-claude-opus"
      claude-sonnet-5: "corp-claude-sonnet"
```

The placeholder belongs to the other two formats, `bedrock-invoke` and `vertex-raw-predict`, where the model ID is part of the route. You still need `model_map` with `anthropic-messages`, because the server refuses any model that has no entry there.